**I'd love to try the Claude Cookbook's SQL notebook, but I assumed I need an existing database full of data first. Do I?**

You don't. "How to make SQL queries with Claude" builds its own test database with Python's `sqlite3`. The `connect` call opens `test_db.db`, or creates the file if it doesn't exist. The `employees` table has four columns: id, name, department and salary.

```python
conn = sqlite3.connect("test_db.db")
cursor = conn.cursor()
cursor.execute("""
CREATE TABLE IF NOT EXISTS employees (
id INTEGER PRIMARY KEY,
name TEXT,
department TEXT,
salary INTEGER
)
""")
sample_data = [
    (1, "John Doe", "Sales", 50000),
    (2, "Jane Smith", "Engineering", 75000),
    (3, "Mike Johnson", "Sales", 60000),
    (4, "Emily Brown", "Engineering", 80000),
    (5, "David Lee", "Marketing", 55000),
]
cursor.executemany("INSERT INTO employees VALUES (?, ?, ?, ?)", sample_data)
conn.commit()
```

`executemany` loads the five sample rows, and `conn.commit()` saves them.